Suppose one call to the Claude API fails with HTTP 401 because of a revoked key, and a later call fails with HTTP 500 because of an Anthropic service issue. Python code would see two different exception classes, `AuthenticationError` and `InternalServerError`. With the Go SDK, both failures have an identical type, because that SDK has no per-status error classes. Whatever the status, any response outside the 2xx range is reported to Go programs as `*anthropic.Error`.